**Should non-delta events be filtered out before the accumulator sees them?**

They should not. When building live previews for a Claude Managed Agents session in Go, it can seem natural to pass only the delta events to the accumulator. The intended use is broader: each event read from the stream goes in, deltas and all others alike. In the beta Anthropic Go SDK, the receiving call is `acc.Accumulate(event)` on an `anthropic.BetaManagedAgentsEventAccumulator`.

```go
stream := client.Beta.Sessions.Events.StreamEvents(ctx, session.ID, anthropic.BetaSessionEventStreamParams{
    EventDeltas: []anthropic.BetaManagedAgentsDeltaType{"agent.message"},
})
defer stream.Close()

var acc anthropic.BetaManagedAgentsEventAccumulator
for stream.Next() {
    acc.Accumulate(stream.Current()) // no filter
}
if err := stream.Err(); err != nil {
    panic(err)
}
```